**`createUserAndWait` in the Zoom plugin**

`createUserAndWait` is the webhook activation pattern in the Zoom plugin's user-and-meeting use case, in Anthropic's knowledge-work-plugins repository. It creates the Zoom user with the example's `createUser` function and returns a promise. That promise's `resolve` and `reject` functions, a timeout and the user go into a `pendingUsers` Map under the user's ID. When the webhook has not fired within 5 minutes (300000 ms), the timeout deletes the entry and rejects with an activation-timeout error.

```javascript
const pendingUsers = new Map();

async function createUserAndWait(userInfo, accessToken) {
  const user = await createUser(userInfo, accessToken);
  return new Promise((resolve, reject) => {
    const timeout = setTimeout(() => {
      pendingUsers.delete(user.id);
      reject(new Error(`User ${user.id} activation timeout`));
    }, 300000); // 5 minute timeout
    pendingUsers.set(user.id, { resolve, reject, timeout, user });
  });
}
```